A developer who runs out of usage while working in Claude Code, in the terminal or an IDE, can't currently redeem a limit reset there. The way around this is to open Claude in a browser, Claude Desktop or a mobile app and use it from Settings > Usage. Claude Code then benefits too, because a Claude account shares its usage limits. The control to look for, on eligible plans that have been given a reset, is the "Reset for free" button.